**Q: We need to move a big codebase with lots of separate services to a new framework. Which agent arrangement fits that?**

Anthropic uses that scenario to illustrate the agent teams pattern in its April 2026 article on multi-agent coordination patterns. A coordinator spawns multiple worker agents, called teammates, as independent processes. They claim tasks from a shared queue, work autonomously across multiple steps and signal completion. In the migration example, the coordinator assigns each service to a teammate, which handles dependency updates, code changes, test fixes and validation. The coordinator collects the completed migrations and runs integration tests across the full system. Anthropic recommends agent teams when subtasks are independent and benefit from sustained, multi-step work.